**Q: Is it right that Presien saw a drop of more than 70% in serious safety events after it started using Claude?**

A: Yes, that matches what Anthropic's case study on Presien reports. Critical safety events dropped by over 70% within the first three months of deployment. The figure covers early deployments of /loop, Presien's Claude-powered platform that reasons over live data from construction and mining sites. The case study also describes a change in how people spend their time: without hours of daily video review, safety managers and site supervisors are onsite with their teams instead of sitting at a desk watching clips.